**Different thinking levels for different workloads**

One application can contain work that must be fast and cheap alongside demanding agentic coding. Claude Opus 5 accommodates both through a single control over how much it thinks. Wherever evals show that quality survives, `low` and `medium` should be used liberally, because they consume a fraction of the tokens and latency and are the main way to manage cost and speed. The hardest coding and agent runs call for `xhigh`. That control is the effort parameter, whose default and recommended starting point is `high`.